Version 2.1 of the Contributor Covenant is the basis for the conduct rules that govern participation in Anthropic's Rust SDK project. The document adapted from it covers expected and unacceptable behavior, scope, reporting and enforcement, and it credits the Contributor Covenant by name and version number. That document is the Code of Conduct of the Anthropic SDK for Rust, in the anthropics/anthropic-sdk-rust repository on GitHub.